Exploring information, analyzing risk and supporting underwriting decisions through natural-language interactions are the uses that one Claude marketplace listing claims for its plugin. The tagline on that listing states the idea in two short sentences: "Ask questions. Get underwriting insights from Verisk." The plugin described this way, which is available for authorized customers, is Verisk Underwriting Intelligence.